"How little can I write and still get everything?" asks the developer of a marina's berth-scheduling helper. The harbor office keeps its bookings in a hosted calendar service, and the first version should offer Claude all of that service's actions with no filtering.

In the Messages API, the MCP connector (beta) attaches a remote Model Context Protocol (MCP) server, and an `mcp_toolset` entry in `tools` configures the server's tools. Two required fields are enough:

```json
{"type": "mcp_toolset", "mcp_server_name": "google-calendar-mcp"}
```

Because `default_config` and `configs` are absent, the system defaults apply. Each tool gets `enabled: true`, so all of them are on. Each also gets `defer_loading: false`, so no tool description is held back from the model at the start. The request must still define `google-calendar-mcp` in `mcp_servers` and send one `mcp-client` beta header that the platform accepts.